**How to Teach Claude a Firm's Standard Workflow with a Skill**

Anthropic's guide "Claude for the financial industry" names three building blocks for fitting Claude to a firm. Connectors give Claude access to the firm's data. Skills teach it to complete specific tasks in a repeatable way. Plugins bundle skills, subagents and connectors into installable packages for a specific job. These steps concern skills.

1. **Choose work with a standard format.** A skill is a reusable, encoded workflow made of instructions, templates and, optionally, scripts, and it is best used for work that follows a standard format. Anthropic calls skills especially valuable in heavily regulated industries like financial services and insurance, where consistency matters.

2. **Check the pre-built set.** Anthropic has skills ready for PDF, Word, Excel and PowerPoint creation, and firms can also build their own.

3. **Capture the procedure.** In Anthropic's examples, a credit memo skill holds the firm's template, required disclosures and formatting, while a KYC (know-your-customer) skill holds the onboarding checks that the compliance team runs on every new client.

4. **Decide whether code is needed.** Simple skills are written in Markdown with no code. More advanced ones can include executable scripts.

5. **Upload it.** Either kind is uploaded in Claude.ai settings (through the customize tab on both web and desktop), in Claude Code or through the API.

6. **Treat data access as a separate block.** MCP Connectors open a specific data source to Claude over the Model Context Protocol (MCP), an open standard through which Claude queries the provider's system directly instead of working from an uploaded copy. Anthropic says this is important for firms with strict data-residency or entitlement requirements.